A maintainer has just seen a retirement proposal for an MCP schema type reach Final and is preparing the follow-up edits. He plans to update only the prose and call it done.

SEP-2596 (created 2026-04-17, Final) lists four changes that schedule a Model Context Protocol deprecation, all landing in the draft specification:

- The feature's entry in `schema.ts` gets a `@deprecated` JSDoc tag citing the deprecation SEP and the revision in which the deprecation takes effect.
- The feature's prose gets a deprecation notice with that same information.
- That revision's `changelog.mdx` gets an entry under the "Deprecated" heading.
- The deprecated registry, the single page of currently Deprecated features, gets a row with the SEP, revision, migration path, and earliest removal.

The feature becomes Deprecated only once that revision is released as Current. SEP-2596 reflects the design as accepted, without later protocol changes.